A partnerships lead at a payments company wants a warm introduction to a startup. She suspects a colleague already knows someone there, but she has no quick way to see who her team is connected to.

Harmonic, which can be added to Claude from the Claude marketplace on claude.com, gives access to a team's network mapping. Three of its listed tools deal with connections and the team network:

```
get_company_user_connections
list_people_in_team_network
list_companies_in_team_network
```

Two are named for the team network, one for its people and one for its companies, and the third is named for user connections to a company. The Harmonic listing also says that its company profiles include network connections alongside funding, location and founders, so she has both the network tools and the profile to consult before asking around.